Fable limit resets granted for the Claude Fable 5.2 launch to Max plans, Ultra plans, premium seats on Team plans, and premium seats on legacy seat-based Enterprise plans expire on March 8, 2027 at 11:59 pm PT. Each reset gives back usage spent on Fable models, and any not used by the deadline lapse. The expiry date is displayed next to the resets in Settings > Usage. Pro plans and standard Team seats follow a different schedule, with a reset that expires on November 16, 2026 at 11:59 pm PT.